Finding a user session and then replaying it are two tasks that can be done through Claude when the session data is held in OpenReplay. The user asks in natural language, which is how queries against OpenReplay data are made with this tool. The tool is the OpenReplay plugin, and its entry in the Claude Marketplace names session search and session replay among its functions.